# How to set up a group in the Telegram plugin's access.json

The Telegram plugin for Claude Code (`telegram@claude-plugins-official`) leaves groups off by default, and each one is opted in individually through `~/.claude/channels/telegram/access.json`.

**1. Add an entry to `groups`.** This object names every group the bot is active in, using the supergroup ID as the key. Supergroup IDs are negative numbers with a `-100` prefix. While the object is empty, the bot works in direct messages only. Each entry carries two fields, `requireMention` and `allowFrom`.

```json
{
  "groups": {
    "-1001654782309": {
      "requireMention": true,
      "allowFrom": []
    }
  },
  "mentionPatterns": ["^hey claude\\b"]
}
```

**2. Choose a value for `requireMention`.** With `true`, the bot answers only when it is @mentioned or replied to. Setting `false` needs a second step outside the file: the bot's privacy mode, Telegram's server-side filter on group messages, must be disabled through BotFather. Message @BotFather, send `/setprivacy`, pick the bot and choose **Disable**.

**3. Decide who may trigger the bot.** The entry's `allowFrom` array limits triggering to the senders it lists. Left empty, as above, it lets any member trigger the bot, although `requireMention` still applies to all of them.

**4. Widen what counts as a mention, if needed.** The top-level `mentionPatterns` key holds an array of regular expressions, matched without regard to case, and a match counts as mentioning the bot. The pattern `^hey claude\\b` above matches text that opens with "hey claude" or "Hey Claude".

The same entry can be created with the command `/telegram:access group add -1001654782309`. The server re-reads the file on every inbound message, so edits apply without a restart, unless `TELEGRAM_ACCESS_MODE=static` has pinned the configuration to what was on disk at boot.